**AGENTS.md in Claude Code**

`AGENTS.md` is a markdown file of project instructions that you write for AI coding agents. When a repository contains `AGENTS.md` and has no `CLAUDE.md` (the markdown file of persistent instructions written for Claude), Claude Code reads `AGENTS.md` as the project instructions. Reading it directly requires Claude Code v2.1.277 or later. There is an exception: in some sessions Claude can't read `AGENTS.md`, and in those sessions you import it from a `CLAUDE.md` instead.